**On a phone, the browser and the Claude app differ for connector sign-in**

A person adding an MCP connector on a phone can be offered sign-in with their Claude account if they use claude.ai in the phone's browser, subject to their plan, but not if they use a Claude mobile app, where the offer is absent on every plan. Claude Desktop presents it as well, under the same plan rules. The offer comes through Claude's **How do you want to sign in?** dialog box, part of the beta Claude sign-in option for connectors.